**Once I've connected Daloopa and S&P Global to Claude, their data comes with it, right? No extra accounts?**

Not necessarily. Using each provider's data in Claude may require a separate subscription or API key from that provider, so check your access with both.

These integrations serve the Retrieve phase, the first step of Claude's three-phase financial analysis workflow (Retrieve, Analyze, Create). In that phase Claude pulls data from integrated sources: Daloopa covers SEC filings and company fundamentals, and S&P Global covers comprehensive market data. What Claude retrieves here becomes the factual foundation for the analysis and deliverables that follow.